While evaluating a vendor's remote MCP server, Aaliyah notices that `<server URL>/server-card` answers `404`. She wonders whether to file a bug with the vendor.

That address is the reserved location for a Server Card, a static JSON document describing a remote MCP server, and publishing one is optional. The MCP Inspector web client (since version 2.21.0) reflects this in the **Server Card** section of **Connection Info** on Streamable HTTP and SSE connections. A response of `400`, `404`, `405`, `406` or `410` means that the server publishes no card, and the Inspector displays that neutrally, never as a warning. The `404` Aaliyah saw is in that group.

Two outcomes do appear as errors: any other status, and a card that is fetched but fails validation.